**Terms that govern the Claude.ai MCP Integration repository**

Anthropic's Commercial Terms of Service, found at https://www.anthropic.com/legal/commercial-terms, are the terms that apply to using the GitHub repository titled "Claude.ai MCP Integration". People use that repository to follow technical changes, report bugs and request features for the Model Context Protocol (MCP) in Claude.ai. Its name on GitHub is anthropics/claude-ai-mcp.